# How to audit the beta values in a first-party Claude API client

Clients tend to accumulate beta values. This procedure checks each one against the request fields in use. The sample client calls Claude Opus 5.5 on the first-party Claude API and uses four features.

**1. List the features the requests contain.** Here they are `fallbacks` set to `"default"`, the `diagnostics` object, `thinking.block_binding` with `input_transformations`, and a task budget.

**2. List the values being sent.**

```text
server-side-fallback-2026-06-01
task-budgets-2026-03-13
```

**3. Compare the two lists.**

- *Server-side `fallbacks`:* `server-side-fallback-2026-06-01` is listed only for the array form. The `"default"` form calls for `server-side-fallback-2026-07-01`, which covers arrays as well, so swap it in.
- *Cache diagnostics:* nothing is missing. The feature is generally available on the Claude API, and including `diagnostics` is the whole opt-in.
- *Thinking block-binding controls:* a value is missing. Add `thinking-binding-controls-2026-08-01`.
- *Task budgets:* the header is correct.

**4. Record the result.**

```text
server-side-fallback-2026-07-01
thinking-binding-controls-2026-08-01
task-budgets-2026-03-13
```

**5. Note which values travel to other platforms.** The fallback beta is confirmed only on the first-party API. The task budgets header also works on Claude Platform on AWS, Vertex AI and Microsoft Foundry, but Amazon Bedrock has no task budgets. The binding beta keeps its name on Claude Platform on AWS, Bedrock and Vertex AI, and is unconfirmed on Foundry. Its placement varies: the `anthropic-beta` header on Vertex AI and on Claude in Amazon Bedrock, and the `anthropic_beta` body field on Bedrock InvokeModel. Use strip-and-retry wherever that header is rejected.